Letter case matters when a Managed Agents agent on Amazon Bedrock lists the tools whose results do or do not contribute fetchable URLs. Tool names are matched exactly, and an uppercase letter does not equal its lowercase form. In the `anthropic_beta_bedrock_agent` data source of the Anthropic Terraform provider, this rule applies to entries of both the `except` list and the `only` list beneath the path below. Every such `tools` entry identifies its tool with a string attribute called `name`.

```text
tools.agent_toolset_20260401.configs.web_fetch.url_sources.server_tool_results
```